**Key map: where each setting sits in a Claude Enterprise MCP tunnel's `values.yaml`**

One naming convention makes the tunnel stack's Helm chart easier to read. Every pod holds two programs, the tunnel client and the proxy, and `gateway` is the chart's word for the pods as well as for the proxy.

A starting file names the tunnel, its routes, and two Kubernetes Secrets. The tokens themselves are never written into it.

```yaml
tunnel:
  id: tnl_01...
  domain: abc123.tunnel.anthropic.com
  connectTokenSecret: tunnel-connect
certificates:
  setupTokenSecret: tunnel-setup
gateway:
  config:
    routes:
      docs: http://docs-mcp.example.corp:8080
      search: http://10.0.12.7:9000
```

When an earlier install is staying in place, create this file in a new directory, which leaves the earlier install's files intact.

| Key | What goes there |
| --- | --- |
| `gateway.config.routes` | Route names and the internal URLs of your servers |
| `gateway.config.upstream.allowed_ips` | The IPv4 ranges that the proxy may reach |
| `gateway.image` | `repository` and `digest` of a `tunnel-gateway` image that you built for a forward proxy |
| `tunnel.client.image` | `repository` and `digest` of a `tunnel-client` image that you built for a forward proxy |
| `imagePullSecrets` | The pull Secret for those images |

The `upstream` key is a sibling of `routes`. Its `allowed_ips` list takes the place of the default private ranges, and it is your defense against server-side request forgery, so make the ranges as narrow as your routed servers permit.

The image settings belong under the `gateway` and `tunnel` keys that the file already has. The pull Secret has to exist before you deploy, and the rendered chart should show your digests on both images.